A result can be confirmed from other angles before it is shared. An analyst might run boundary checks, reverse engineer a total, match the figure against published dashboards, finance reports or prior analyses, trace the data of a few chosen entities by hand, or compute the metric in two different ways and see that both agree. Those five methods are the cross-validation techniques listed in `/validate-data`, a skill in Anthropic's Data Analyst plugin.